Every rooftop quote from a solar installer's estimating agent leaves layout files on the host. Space is getting tight, though the disk isn't full, and the developer has been deleting leftovers one at a time by hand.

Self-hosted Claude Managed Agents on Docker Compose includes a cleanup command, `cma-clean-workspaces`, that removes the volumes of sessions that are archived or past the idle limit. It permanently deletes their files, so prepare first:

1. Copy the files you need from sessions you've finished with and from sessions past the idle limit.
2. From your API client, archive the sessions you've finished with.
3. If the stack has a custom project name, export it as `COMPOSE_PROJECT_NAME`.
4. In the directory that holds `docker-compose.yml`, run:

```bash
docker compose exec sandbox cma-clean-workspaces now
```

Step 1 covers idle sessions because their volumes are removed even if nobody archived them.